An IT administrator inherits a network checklist written for Claude some time ago and starts copying it into the rules for new runner containers. It lists `statsig.anthropic.com`, `*.sentry.io`, `claude.ai` and `platform.claude.com`. The runners belong to a Claude Code self-hosted environment, which executes cloud sessions inside the company network and is in public beta on Team and Enterprise plans.

All four entries can be dropped for runner and session traffic. They appear in some older enterprise network checklists, but the runner doesn't reach them. Feature-flag fetches go to `api.anthropic.com`, and the runner authenticates with the environment secret, the credential that registers runners, rather than interactive OAuth. Host-side flows such as the one-line installer and interactive `claude auth login` do reach `claude.ai`, so she runs those from a host whose egress allows it.